A log analysis product needs to answer a Claude response that contains several tool calls, including the case where a tool name has no handler.

In the Python orchestration-mode example for the Claude API, each subagent loop walks the response content and builds one `tool_result` entry per `tool_use` block, linked by the block's ID. An unrecognized name produces `f"unknown tool: {block.name}"` as the output with `is_error` set to `True`, so that call gets a result too.

```python
tool_results.append(
    {
        "type": "tool_result",
        "tool_use_id": block.id,
        "content": output,
        "is_error": is_error,
    }
)
# after the loop over blocks
if report is not None:
    return report
messages.append({"role": "user", "content": tool_results})
```

All entries from the turn travel together in a single user message. The exception is a turn that called `report_findings`, the custom tool that ends a subtask: the loop returns the report and sends nothing further.